**Q: We sell shirts in several sizes and colors, and I'm unsure how to pass a filled cart to our checkout. Is there guidance for wiring a Claude for commerce agent to a backend like that?**

Read the backend guide in the Claude for commerce repository (github.com/anthropics/commerce-agents). It is written for developers implementing the backend interface, the layer through which the blueprint's agents reach your services. It walks through four topics: identity and credentials, ordered flows, checkout hand-off, and products with options. The last two match your questions.

One design rule helps when you reach the checkout part. No method on the shopping agent's backend interface places an order or moves money. The agent fills the cart, and checkout stages a summary that the customer confirms in your app.